A small job shop has just started using Anthropic's claude-for-manufacturing plugin. Its owner, Ravi, has not yet described what his machines can hold and has no past job costs loaded. He wonders how far to trust a "bid" suggestion.

The plugin's intake form contract requires the recommendation to admit those gaps. When there is no capability profile, the recommendation is constraint-free and says so in `recommendation_reasoning`, the list of strings that explains a recommendation. When there is no cost history, it scores on capability and dates alone and says so in the same field.

Those two caveats are prose on the recommendation, not flags. Ravi will find no true-or-false field for them. He should read `recommendation_reasoning` to learn whether plant constraints or cost history went into the score.